**Our dashboard lists Claude Managed Agents sessions and they all look alike. Can I label them at creation, and include the opening prompt too?**

CreateSession (beta, header `managed-agents-2026-04-01`) handles both. It takes an optional `title` string and `metadata` key-value pairs for labeling, and `initial_events` seeds the session with its first message. The body can also carry `async_tools`:

```json
{
  "agent": "agent_abc123",
  "environment_id": "env_abc123",
  "title": "Auth review",
  "metadata": { "team": "platform" },
  "async_tools": { "type": "enabled" },
  "initial_events": [
    { "type": "user.message", "content": [{ "type": "text", "text": "Review the auth module." }] }
  ]
}
```

Sending `initial_events` starts the agent loop in the same call. It accepts up to 50 events, limited to `user.message` and `user.define_outcome`, and validation is all-or-nothing.